An infrastructure team at a biotech startup keeps its intended Claude settings in a version-controlled file. A CI job compares the file with reality by parsing strings like "On" and "example.com" out of the security control results.

Those strings come from `current_value`, which is display text whose wording can change. The Compliance API's Security posture response offers `setting_name` for comparisons in code. It is the `name` of the entry in the organization's effective settings that the control reads, so the job looks it up in the effective settings of the same organization and compares the value found there.

Three cases need handling:

- `setting_name` is `null` when the control reads no such entry, as with `oauth_conditional_access`.
- The lookup can find nothing even when a name is given.
- Two controls can share one `setting_name`, so results are keyed by the control's `id` instead.